Hackathons and internal champions come last, not first, in a deliberate rollout of AI coding agents. Before widening access, an engineering organization runs a focused pilot group, grows its own in-house expertise, and puts in place the infrastructure that supports success. This four-step order is what Anthropic recommends for agentic coding tools such as Claude Code in the article titled "How to scale agentic coding across your engineering organization."